IP allowlisting (beta) makes no exception for the people who run a Claude organization. Organization admins, and owners in Claude Enterprise, are blocked from a disallowed address just as other people are. Blocked people see a page titled **Your current network can't access this organization**; in Claude Enterprise, it appears on the web and in the desktop apps. To avoid lockout, the organization can optionally give admins or owners a way back in, which opens the allowlist settings and nothing else.